Keeping generated content on brand depends on five kinds of asset in Orshot: colors, fonts, images, videos and audio. Together these make up the user's brand kit. When a design calls for other material, free stock photos and stock video can be pulled directly into it. Claude can do both of these things once the user has added the Orshot connector from the Claude marketplace.